**Removing the mount directory itself**

`rm -rf /mnt/data` and `rm -rf /mnt` produce different reasons in Claude Code. On macOS, Linux and WSL, the first falls under the mounted drive prompt and reads `Dangerous rm operation on mounted drive path: <path>`. The second targets `/mnt` itself, and the same holds for `/Volumes` and `/media`: Claude Code reports these as critical paths, its name for directories shielded from `rm` and `rmdir`. Recursive and non-recursive commands alike then display `Dangerous rm operation on critical path: <path>`.